The `Query` object returned by `query()` in the TypeScript Agent SDK has six methods for inspecting a session. `initializationResult()` returns the full initialization result, including supported commands, models, account info and output style configuration. `supportedCommands()` returns available commands, and from Agent SDK v0.3.216 the list reflects mid-session command changes. `supportedModels()` returns available models with display info, `supportedAgents()` returns subagents, `mcpServerStatus()` reports on connected MCP servers, and `accountInfo()` returns account information.

```typescript
initializationResult(): Promise<SDKControlInitializeResponse>;
supportedCommands(): Promise<SlashCommand[]>;
supportedModels(): Promise<ModelInfo[]>;
supportedAgents(): Promise<AgentInfo[]>;
mcpServerStatus(): Promise<McpServerStatus[]>;
accountInfo(): Promise<AccountInfo>;
```